**Simplest way to cache every turn of a message thread**

*What's the least-effort caching setup for Claude API message threads (beta) in the Python SDK?*

Put a top-level `cache_control` on every request. The API attaches it to the last cacheable block in that request's `messages`, so each turn reads the prior conversation from the cache and writes its new turn. It is a fixed field, so its value must be identical across the thread.

```python
client = anthropic.Anthropic()

first = client.beta.messages.create(
    model="claude-opus-5-6",
    max_tokens=1024,
    cache_control={"type": "ephemeral"},
    messages=[{"role": "user", "content": "I have a question about an order."}],
    thread={"type": "create"},
    betas=["message-threads-2026-08-12"],
)
second = client.beta.messages.create(
    model="claude-opus-5-6",
    max_tokens=1024,
    cache_control={"type": "ephemeral"},
    messages=[{"role": "user", "content": "How long is standard shipping?"}],
    thread={"type": "continue", "previous_message_id": first.id},
    betas=["message-threads-2026-08-12"],
)
```

Caching begins once the full conversation, with `system` and `tools`, reaches the minimum cacheable length.